`gene-database` and `biothings-database` are two of the gene, variant and annotation skills in Anthropic's Claude Science app. When enabled, `gene-database` draws on NCBI Gene / Datasets to look up a gene by symbol or ID, covering RefSeqs, GO terms, genomic location, associated phenotypes and batch retrieval. `biothings-database` draws on BioThings.io (MyGene, MyVariant, MyChem, MyDisease) to resolve identifiers across databases or pull aggregated annotation for a gene, variant, compound or disease in one call.